**Q: I figured Priority Tier was the way to go for Anthropic's newest models. Can I put our Claude Fable 5.2 traffic on it, or is fast mode the only extra?**

Priority Tier isn't an option here: it supports neither Claude Fable 5.2 nor Claude Mythos 5.2. Fast mode is a separate feature, and both models support it in Messages API requests.

Two cautions apply. Fast mode's platform availability is listed per model, so confirm that your model and platform combination is covered before depending on it. The support also refers to the Messages API. If you move a Claude Managed Agents agent to either model and its `model` object sets `speed: "fast"`, that setting has to be removed.